Tomás leads a security operations group that already has its monitoring tools in place. Now that colleagues are using Claude, he wonders whether he will have to watch it somewhere separate or whether it can feed the systems his analysts open every morning.

Anthropic's webinar "Securing & Governing Claude: The Compliance API and Security Integrations" addresses this. According to the webinar, Claude plugs into the security stack a team already runs, meaning its existing collection of security tools. Two kinds of data flow into those tools: conversation content and activity events.

Anthropic says this applies across both Claude Enterprise and Claude Platform. For Tomás, whose company uses both, the webinar's segment on fitting Claude into a security stack is the part that shows how that content and those events reach his team's current tools.